**Test plan: the message builder of an async tool loop**

The component under test builds the next request for an agent on the Claude Messages API. The agent uses async tools: a slow call gets a running result (`status: "running"`), its outcome follows as a late result, and Claude calls the declared wait tool when it has nothing else to do. An "unfinished call" means a `server_tool_use` or `mcp_tool_use` block with no result in the response.

**Case 1: new slow call.** The response has an unfinished call, `stop_reason` `tool_use`, and a `tool_use` block for `train_model` (`toolu_11`). An earlier async call, `toolu_05`, has finished. Expect one `user` message that answers the response's `tool_use` blocks and may carry the late result:

```json
{
  "role": "user",
  "content": [
    { "type": "tool_result", "tool_use_id": "toolu_11", "status": "running", "content": "Training started" },
    { "type": "tool_result", "tool_use_id": "toolu_05", "content": "Dataset check passed" }
  ]
}
```

**Case 2: wait call.** The response has an unfinished call, `stop_reason` `tool_use`, and a wait call. Expect the wait call to be answered rather than held. The API runs the unfinished call on the next request, so holding would delay it.

**Case 3: truncation.** The response has an unfinished call and `stop_reason` `max_tokens`. Expect `messages` to exclude the response. Repeat for any value besides `pause_turn` and `tool_use`.

**Case 4: programmatic call.** A `tool_use` block's `caller` names code execution, and another async call has finished. Expect a final result for the programmatic call. The other call's late result is allowed in that same message.

**Case 5: the user types early.** Text arrives while a server tool call, an MCP connector call, or a run of Claude's code is unfinished. Expect only `tool_result` blocks in the `user` message, with the text stored until a response leaves none of them unfinished.